During a network outage, a site reliability engineer halts a group of Claude Managed Agents sessions and the command exits with an error. She needs to know whether the halt took effect. In openshell-policy, a reference in anthropics/claude-quickstarts, each step of a stop (emptying the network rules, stopping the sandbox, interrupting the session) is recorded as a `halt` entry in the ledger. A step that fails does not block the others, and the stop stands even when no gateway can be reached at all. `agentpolicy stop` then exits non-zero and names the failed steps. Nothing retries them.

One failure is different. If the ledger itself cannot be written, as on a full disk, the steps still run, but the command says the stop is not recorded. In that case the dispatcher would serve those sessions again.